A professor who has just set up a tool for a law school clinic can face two gaps: not knowing what to do first, and not knowing what the tool can do. One offer is meant to close both in the legal-clinic plugin of Anthropic's claude-for-legal repository on GitHub. After the clinic's configuration, called the practice profile, is saved, Claude is instructed to offer a tailored list of the plugin's strongest uses instead of a generic template, unless the professor already stated a concrete first task. That instruction comes from the plugin's cold-start-interview skill.